**Maven dependencies for a Spring AI chatbot with Claude and MCP**

To pair Anthropic's Claude with tools from Model Context Protocol (MCP) servers, the Java Spring AI chatbot example adds one starter for the Anthropic model and one for the MCP client. Its `pom.xml` needs both entries, which share the group `org.springframework.ai`. The artifacts are `spring-ai-starter-model-anthropic` and `spring-ai-starter-mcp-client`.

```xml
<dependency>
    <groupId>org.springframework.ai</groupId>
    <artifactId>spring-ai-starter-model-anthropic</artifactId>
</dependency>
<dependency>
    <groupId>org.springframework.ai</groupId>
    <artifactId>spring-ai-starter-mcp-client</artifactId>
</dependency>
```